**Seeing a tool's input while it is being written**

An application on the Claude API can receive the input of a tool call progressively, as that input is written, rather than only once the call is finished. A fragment received midway may not be valid JSON, and that can remain true until the last piece has arrived. The feature that delivers tool input in this way is named fine-grained tool streaming.